**A deploy script stops on a validation error**

A bakery chain's ordering agent is configured by a script. Right after the developer added a second model for guidance, the script began failing with a 400.

That second model is an advisor in Claude Managed Agents (beta), enabled through `advisor` in the `multiagent` block. Two mistakes around it produce a 400 validation error:

1. **A name clash.** An enabled advisor reserves the name `anthropic.advisor`. While it is enabled, the `predefined_agents` lists of `subagents` and `workflows` can't hold an agent literally named that.
2. **An invalid model pairing.** The advisor must meet a minimum capability level, and the agent's model must not be more capable than it. A bad pair is rejected when the agent is saved, and again when a session is created.

The advisor also can't be listed in either `predefined_agents` list. Its model goes in the `advisor` setting. Amazon Bedrock doesn't offer advisor models.